`Anthropic(api_key=key, auth_token=token)` changed meaning between major versions of the Python `anthropic` SDK for the Claude API.

```python
client = Anthropic(api_key=key, auth_token=token)
# v1: sent `X-Api-Key: <key>` and `Authorization: Bearer <token>`
# v2: raises `ValueError`
```

Version 1 did have a conflict check, but it was narrower and used another exception. It raised `TypeError`, and only when two of `credentials`, `config` and `profile` were passed. Version 2 is the first to use API version `2026-10-21`.